Darnell trains junior staff at an advertising agency and is writing a one-page cheat sheet. He wants the exact name of every skill in the Facebook and Instagram ads plugin the team uses with Claude, so that nobody has to guess.

The plugin is Meta Ads Skills by PaidSync.ai, and it includes seven skills:

- `meta-account-audit`
- `meta-audience-overlap`
- `meta-budget-bid-review`
- `meta-campaign-build`
- `meta-creative-fatigue`
- `meta-lead-ads`
- `meta-pixel-capi-check`

Every name begins with `meta-`, and the rest states the job: auditing an account, finding ad sets that aim at the same people, reviewing budgets and bids, planning a campaign, spotting ads that are wearing out, handling lead ads, and checking the pixel and Conversions API setup. Darnell can also note that the plugin includes the Paidsync connector in addition to these seven skills.